**Q: A teammate told me I can't open a Zoom WebSocket without a Server-to-Server OAuth token. Is that true?**

Your teammate is right, according to the WebSocket connection guide in the Zoom plugin from Anthropic's knowledge-work-plugins repository. Its authentication rule reads: "WebSocket connections require a valid Server-to-Server OAuth access token." Server-to-Server OAuth, shortened to S2S OAuth in the guide, is the flow in which the guide's code exchanges an account ID, client ID and client secret for an access token. That token is then passed in the `access_token` parameter of the WebSocket URL. Because these tokens expire after 1 hour, staying valid also means refreshing the token before expiration.